**Where the Mantle bearer token comes from**

Before Claude Desktop on 3P, the third-party inference configuration of Claude Desktop, can connect to Amazon Bedrock Mantle, the administrator needs an AWS account with Claude models enabled and a bearer token. IAM Identity Center does not have to be set up for Mantle, so those steps are left out. The token is generated in the Amazon Bedrock console of the same account, under **API keys**. The result, whether long-term or short-term, is an Amazon Bedrock API key, and that key is the Mantle bearer token.